A Claude Managed Agents session on a self-hosted environment may stay `idle` with `stop_reason: requires_action` while showing no error event. This is how a worker's failure on a claimed work item looks; a memory-store mount error is one cause. Putting the work back in the queue, so the next worker claim picks it up, takes a `user.interrupt`, an event that ordinarily does nothing to an idle session.